A newly promoted IT manager at a regional logistics company has inherited the firm's cloud security setup. In one week she has to write new access rules, find out why a dispatcher keeps losing his connection, check whether older settings still make sense, and look into a suspicious event. She would like one tool inside Claude for all four jobs.

The company runs on Zscaler, and the Zscaler plugin in the Claude marketplace, listed at claude.com/marketplace/plugins/zscaler, is meant for managing the Zscaler cloud security platform. Its listing names four kinds of work that match her list: creating and managing policies, troubleshooting connectivity, auditing security configurations, and investigating incidents. The listing describes this work as spanning the full Zscaler ecosystem, which includes private access (ZPA), internet access (ZIA) and four other products.